A Claude Code mod that writes an environment variable can learn the outcome from the resolved value as of version 2.1.301: `{}` means the variable was set or unset, and `{ deny }` explains why the write was not made. The call that behaves this way is `$.env.set`. Error handling in mod hooks was narrowed in that version too. Only a throw or a timeout triggers it, and events raised beneath a hook's own calls pass that hook by without consulting the handler, which is `.catch`.